`client.beta.sessions.threads.events.stream(thread_id, session_id=...)` is the Python SDK call that streams one thread's events in Claude Managed Agents (beta), a thread being a single agent's event stream within a session. A loop draining it should break on `session.thread_status_idle`:

```python
for event in client.beta.sessions.threads.events.stream(
    thread_id, session_id=session_id
):
    if event.type == "session.thread_status_idle":
        stop_reason = event.stop_reason
        break
```

Afterwards, examine `stop_reason` the same way as for the session-level idle event, `session.status_idle`, whose `stop_reason` has the same shape.